**Claude Code and Cowork sessions: visible to compliance tooling or not? We're on Claude Enterprise.**

Visible. For Claude Enterprise, the Claude Compliance API, which security and compliance platforms connect to for monitoring Claude activity, gives access to session content from both products. Cowork sessions are covered via Claude, Claude Desktop and Claude Mobile. Claude Code sessions are covered via the CLI and Claude Desktop. The session content includes prompts and responses, the content of tool calls, and skills and artifacts content captured as transcript text. Before any integration can read this data, your organization's Primary Owner has to enable the Compliance API, since no other role can turn it on.